**Q: I assume the openshell-policy audit collector runs inside each sandbox, so I need to copy its logs out before the sandbox shuts down. Right?**

No. In the openshell-policy reference in anthropics/claude-quickstarts, the collector (`agentpolicy collect-audit`) runs beside the NVIDIA OpenShell sandboxes, not in them. It reads the stream of decisions that each sandbox's supervisor sends to the gateway and writes the allowed ones under `state/ocsf`. Two things follow from that placement. Nothing an agent does can rewrite what has been collected, which matters because the design treats the agent and every process in its sandbox as untrusted. And nothing has to be copied out of a sandbox before it stops.